A turn-scoped system message is how a harness delivers a progress reminder to Claude Fable 5.2. It uses `clear_at: "next_user_message"`, a beta feature that requires the `mid-conversation-system-clear-at-2026-08-21` header, and it goes after the latest tool results. The approach works only on platforms that support mid-conversation system messages. Anthropic suggests this wording:

```text
The user hasn't heard from you in a while: say in a few words what you're doing, then continue.
```